**I keep reading my agent's report, spotting misses, and messaging it fixes by hand. Can Claude Managed Agents take over that review cycle?**

Yes, if you can write down what a finished report looks like. Put those criteria in a rubric, then start the session with a `user.define_outcome` event in place of a `user.message`.

That turns a one-off instruction into a loop. The agent produces the deliverable, the harness grades that iteration against your rubric, and the agent revises until the work passes. You author the standard, while the grading and revising happen without your follow-up messages. The optional `max_iterations` field bounds the loop, with a default of 3 and a maximum of 20. Send only `user.define_outcome` as the kickoff, and do not pair it with a `user.message`.